**I'm new to the Litigation Counsel Plugin and want to read up on one specific case. Where do I look, and what will I find there?**

Open the matter's own folder, `matters/[matter-slug]/`, where the slug is the matter's short identifier. In the Litigation Counsel Plugin (`litigation-legal` in anthropics/claude-for-legal), that per-matter folder is the layer where humans read and edit, and it holds two files. `matter.md` has the narrative intake along with the theory and posture of the matter. `history.md` is an append-only event log for the matter. For a matter with the slug `acme-v-us-2026`, the paths would be:

```
matters/acme-v-us-2026/matter.md
matters/acme-v-us-2026/history.md
```